The Managed Agents API offers self-hosted sandboxes with beta status on both the Claude API and Claude Platform on AWS, for all models. Self-hosted sandboxes run an agent's tool calls on infrastructure you control while Anthropic keeps running the agent. The beta label applies to every model alike, and every Claude model available in Managed Agents is supported. You set the model on the agent, not on the environment.